Reads and deletes in the Claude Compliance API state their scope requirements differently when they reject a key with a 403. For a read, several scopes can qualify, one of them being the read-only audit scope `read:org_audit`, which is valid for every read endpoint. Holding any one of them is sufficient, and the message introduces them with `Needed one of:`. For a delete, one specific scope is mandatory, and the message marks it with `Needed:`.